**Where does the model name go, and how do I print the reply?**

*Rust + Claude Files API. PDF uploaded, user message with the file reference written. Last two lines, please.*

Wrap the message in request parameters, then send it and print the text. With the Anthropic Rust SDK and the model `claude-opus-5-6`:

```rust
let question = MessageParam::user([
    DocumentBlockParam::from_file_id(&file.id).into(),
    ContentBlockParam::text("Summarize this report."),
]);
let params = MessageCreateParams::new("claude-opus-5-6", [question], 16000);
println!("{}", client.messages().create(params).await?.text());
```

`MessageCreateParams::new` receives the model name first, then the messages as an array (here just `[question]`, which holds the document reference and the question), then `16000`. `client.messages().create(params).await?` sends the request, and calling `.text()` on the response gives you Claude's answer to pass to `println!`.